# Deciding Where a Skill's Content Goes

An author building a skill for a Claude Code plugin usually has mixed material to place. The skill-development skill in Anthropic's plugin-dev toolkit says skills supply specialized workflows (multi-step procedures for specific domains), tool integrations (instructions for specific file formats or APIs), domain expertise (company-specific knowledge, schemas, business logic) and bundled resources (scripts, references and assets for complex and repetitive tasks). Its guidance on placing that material can be put as four questions.

**Is it an essential procedural instruction or workflow guidance?** Keep it in `SKILL.md`, the skill's required instruction file.

**Is it detailed reference material, a schema or an example?** Put it in a file under `references/`. Such files are the preferred home for detail unless the information is truly core to the skill, since they leave it discoverable without hogging the context window. Whichever place is chosen, the information should not appear in both `SKILL.md` and a references file.

**Is it code that keeps being rewritten, or a task that needs deterministic reliability?** Save it as executable code, in Python, Bash or a similar language, under `scripts/`. The guidance illustrates this with `scripts/rotate_pdf.py` for PDF rotation tasks.

**Is it a file that will be used in the final output?** Place it under `assets/`. Fonts, icons, images, templates, boilerplate code and sample documents that get copied or modified belong there; `assets/logo.png` and `assets/frontend-template/` are two of the examples given. Assets are not meant to be loaded into context, so Claude can use them without doing so, and output resources stay apart from documentation.